A game studio's tools lead, Marek, wants everyone to tag their coding sessions by title so that usage reports show what each game consumed. Half the team works through Amazon Bedrock, and he needs to know who can take part. The feature is the Claude Code `/project` command, which reports a session's usage under a claude.ai Project, and it has firm prerequisites.

It is available on Enterprise plans, depending on the organization's data and compliance setup. Each person needs Claude Code v2.1.345 or later and feature-flag fetching. The session must be signed in with a claude.ai account, must not be a cloud session, and must not have `CLAUDE_CODE_ATTRIBUTION_HEADER` set to `0`. It must also use the Anthropic API itself, which excludes LLM gateways, a Claude apps gateway, a custom `ANTHROPIC_BASE_URL`, Amazon Bedrock, Claude Platform on AWS, Google Cloud's Agent Platform, and Microsoft Foundry. Marek's Bedrock sessions don't qualify.